Owning a Claude Team plan isn't enough, on its own, to send the plan's monthly Claude API credits to a Claude Console organization. The same person must also hold the Admin or Billing role in that organization. The reverse is true too: a Console Admin can claim only if they're the plan's Primary Owner or Owner (Team) or its subscriber (Max or Ultra). These paired roles are the prerequisite for claiming subscriber API credits. Anyone lacking an organization can set one up during the claim flow or first at platform.claude.com.